**Writing a multiline prompt in any terminal**

A prompt that spans several lines can't be typed in the Claude Code CLI with plain Enter, since that key sends the message to Claude. Shift+Enter adds a newline in most terminals, but its support depends on the terminal emulator. Two options are independent of the terminal and require no configuration at all: press Ctrl+J, or type `\` followed by Enter. Either one moves to a new line and leaves the message unsent.